**What does a successful enrollment link response look like?**

I'm writing a mock for our tests and haven't called the real Claude API endpoint yet. Could someone show me a realistic success payload for creating an action URL with `enroll_end_user`?

**Answer:** Here is an example 200 response from the Create Action URL endpoint (`POST /v1/user_profiles/{user_profile_id}/action_urls`) for the `enroll_end_user` action:

```json
{
  "expires_at": "2026-03-15T10:15:00Z",
  "type": "user_profile_action_url",
  "url": "https://platform.claude.com/user-profiles/enrollment/M3J0bGJxZ2ppMnptbnB1"
}
```

The payload is a `UserProfileActionURL` object. Its `type` is always `user_profile_action_url`, so keep that constant in your mock. The `url` is the link for the person who takes the action, and `expires_at` is the RFC 3339 time at which that link stops working.